Late on a Friday, the engineer behind a brewery's batch-planning agent lists two ideas for stopping a run of 400 and 403 errors: allow more hostnames, or remove the network limits. The agent runs on Claude Managed Agents (beta), and the errors come from code in its `limited` cloud sandbox that calls the Claude API. The messages say that requests from a sandbox with restricted network access are not allowed.

Neither idea is right. The Claude API itself returns these errors, so extra entries in the environment's `allowed_hosts` leave them unchanged. Switching to `unrestricted` networking should not be done either, because anything in the sandbox can then leave it.

The remedy is to find the rejected Claude API calls in the brewery's sandbox code and move them out of the sandbox, while its networking stays `limited`.